**Minimal Python example for streaming a Claude Managed Agents session?**

With the Python SDK and Claude Managed Agents (beta), open the stream in a `with` block, send the message inside it, then iterate. Here `client` is your SDK client and `session` is an existing session:

```python
with client.beta.sessions.events.stream(session.id) as stream:
    client.beta.sessions.events.send(
        session.id,
        events=[
            {
                "type": "user.message",
                "content": [{"type": "text", "text": "Summarize the repo README"}],
            },
        ],
    )

    for event in stream:
        match event.type:
            case "agent.message":
                for block in event.content:
                    if block.type == "text":
                        print(block.text, end="")
            case "session.status_idle":
                break
            case "session.error":
                break
```

Response text sits in the `text` blocks of each `agent.message` event's `content`. The loop exits on `session.status_idle`, meaning the agent awaits input, or on `session.error`.